A release engineer named Tomasz has a mod in Claude Code that lists build results in its own pane. The list is longer than the pane, and he has been enlarging his terminal window just to see the last rows.

Claude Code gives such panes scroll keys in the `Pane` keybinding context, which applies while a pane drawn by a mod has keyboard focus. The defaults are:

| Key | Action | Effect |
| :- | :- | :- |
| Up | `pane:scrollUp` | Scrolls up when the pane has more rows than it can show |
| Down | `pane:scrollDown` | Scrolls down under the same condition |
| PageUp | `pane:pageUp` | Moves up a page |
| PageDown | `pane:pageDown` | Moves down a page |
| Home | `pane:top` | Jumps to the top |
| End | `pane:bottom` | Jumps to the bottom |

Tomasz moves focus toward the pane with Ctrl+X Tab (`abovePrompt:focus`, which steps through the band above the prompt and then each open pane), then presses End to reach the final rows.